**Our finance report only cares about monthly caps. Can I stop the spend limits API from returning the daily and weekly rows too?**

Use the optional `period[]` query parameter on List Effective Spend Limits, the Claude API's beta endpoint for Claude Enterprise organizations. It's an array of up to 3 items, drawn from `"daily"`, `"weekly"` and `"monthly"`, and it narrows the report to the limit periods you name.

```bash
curl -G https://api.anthropic.com/v1/organizations/spend_limits/effective \
    --data-urlencode "period[]=monthly" \
    -H 'anthropic-version: 2026-10-21' \
    -H "Authorization: Bearer $ANTHROPIC_API_KEY"
```

Without `period[]`, you get a row for every period in which each member resolves a spend limit, which is why you've been seeing the daily and weekly entries.